**Someone told me Rust users have to reverse-engineer Claude Managed Agents calls from another language's SDK. True?**

No. Anthropic has a Rust SDK with its own beta support for Managed Agents, and its method signatures are written down in a file named `api.md` in the `anthropic-sdk-rust` repository (`https://github.com/anthropics/anthropic-sdk-rust`). Read the signatures there instead of inferring them from Python or TypeScript.

Two naming conventions will orient you. Agents are reached through method calls, the same form that the Java SDK uses:

```rust
client.beta().agents()
```

The Managed Agents types in Rust start with `BetaManagedAgents`, so a search for that prefix shows which types belong to the feature.